"What stops this thing from going round forever?" asks the owner of a climbing gym, reviewing a Go assistant in which Claude can freeze memberships once front-desk staff agree. The developer had recently tidied the setup code and considered dropping a limit that looked unnecessary now that staff approve everything.

The assistant uses the beta tool runner in the Claude API Go SDK (`BetaToolRunner`, `toolrunner` package), which repeats the tool-use loop automatically. The setting that bounds that loop is `MaxIterations`, and it should be kept set when tools are gated by approval checks.

The two mechanisms do different jobs. The approval check, placed in the tool's handler before the work, blocks one call: its error returns to Claude as a `tool_result` with `is_error: true`, and the membership is left alone. `MaxIterations` puts a bound on the loop as a whole.